Prefill means supplying the start of the assistant message in a request. On Claude Fable 5.2 and Claude Mythos 5.2, a prefilled assistant message returns a 400 error, just as it does on Claude Fable 5.1. System prompt instructions are the replacement. Messages API requests to these two 5.2 models should also leave out three sampling parameters: `temperature`, `top_p`, and `top_k`.